An engineer at a freight company maintains a small internal HTTP wrapper that all of the company's scripts use. She is adding calls that manage Claude's Slack channel settings, and she wonders why her hand-built requests need something that a colleague's SDK script never mentions.

The calls go to the Claude Tag API, a beta for Claude Enterprise organizations that configures Claude Tag, which is Claude working as a teammate in Slack. Every request to it must carry this value in the beta header:

```
experimental-claude-tag-2026-10-21
```

The SDK and the `ant` CLI send that value automatically, which explains why the colleague's script contains no trace of it. A home-made wrapper gets no such help, so she has to add the value to each Claude Tag API request, reads as well as writes. Her other option is to move those calls to the SDK or the `ant` CLI.